The irrigation schedules from a farm-management app keep coming back without rainfall figures. The backend calls the Claude API with a custom bundle of instructions and scripts, and one script requests a forecast from a weather provider. The same script works on the developer's laptop.

That bundle is an Agent Skill, and on the Claude API a Skill runs in the code execution tool's container with no network access. It cannot call external APIs or reach the internet, so the forecast request has nowhere to go. Claude Code allows full network access and claude.ai varies by settings, but the Claude API allows none.

The fix is to move the lookup out of the Skill. The app's own server fetches the forecast and includes it in the Messages API request, and the Skill keeps the scheduling rules and the scripts that calculate offline.